# Platform team ticket: Resumable Messages on Amazon Bedrock

**Reported.** An application team moved a summarizer to `bedrock-runtime` and listed three problems with Resumable Messages.

**"Can we use it through Converse?"** No. On `bedrock-runtime` the feature works only through InvokeModel, and Amazon Bedrock doesn't offer it in AWS GovCloud. The other platforms are the Claude API, Claude Platform on AWS, Claude Models on Google Cloud (Anthropic managed and Google managed) and Microsoft Foundry. It is a beta everywhere, with the header `resumption-2026-10-08`, provided under your agreement with Anthropic, such as the Commercial Terms of Service, and the Beta Services section of the Service Specific Terms. Fourteen models support it: `claude-fable-5-2`, `claude-fable-5-1`, `claude-fable-5`, `claude-mythos-5-2`, `claude-mythos-5-1`, `claude-mythos-5`, `claude-opus-5-6`, `claude-opus-5-5`, `claude-opus-5`, `claude-opus-4-8`, `claude-sonnet-5-6`, `claude-sonnet-5-5`, `claude-sonnet-5` and `claude-haiku-5-5`.

**"Resuming requests return 400s."** Keep the token in both cases you logged. `resumption_token_invalid` means that the token is malformed or wasn't issued by Anthropic, so pass it along exactly as received. `resumption_request_changed` means that a field, beta header, user profile or block no longer matches what the token allows, or that `max_tokens` is too low. Reordered keys can count as a difference, so check any layer that rewrites the request. Correct it and reuse the token.

**"Our first request disconnected and we have no token."** That is expected. The API delivers a token only as a response finishes, so an interrupted first request can't be resumed. Apply the error recovery procedure for streaming messages.